**Pre-launch review: did I miss a caching step for the memory tool?**

*My support agent on the Claude API uses prompt caching and the memory tool. The reviewer wants a written note on how the two interact, and I honestly can't find anything to write.*

Your note can be a single line: the memory tool is a standard client tool and has no special interaction with prompt caching. It needs no dedicated breakpoint or separate treatment. The ordinary rules for tool definitions cover it. Put `cache_control: {"type": "ephemeral"}` on the last entry in the `tools` array, which caches every definition from the first tool through that marker. Keep those definitions stable, because modifying tool definitions invalidates the whole cache across tools, system and messages.